**`GET /v1/deployment_runs` and its permission**

`GET /v1/deployment_runs` lists deployment runs on Claude Models on Google Cloud (Anthropic managed). Although it is a listing route, the IAM permission it needs is `deployments.get`; `deployments.list` authorizes only `GET /v1/deployments`. `deployments.get` also covers `GET /v1/deployment_runs/{deployment_run_id}` for a single run and `GET /v1/deployments/{deployment_id}` for a single deployment. The read-only role `roles/claude.viewer` includes it, as do the User and Admin roles.